Every month a pharmacy benefits analyst cleans a patient-level export by hand and pastes totals into a report. She would prefer that Claude run the calculations and hand her a finished file, and she also wonders about having it pull reference data from a website along the way.

File creation & code execution in Claude Enterprise fits the first part. The feature is covered as an Eligible Service under versions of Anthropic's Business Associate Agreement (BAA) accepted after 12/2/25, in an organization whose Primary Owner has activated HIPAA compliance and accepted the BAA.

The coverage excludes network access and use of external websites. Running code on her export and producing the report file is inside the BAA, while having that work reach out to a website is outside it. She should keep the job with patient data free of network access and external sites.